Before a team meeting, engineering manager Lucía wants to show how the tool permissions and outside server connections of her coding agent were configured in each version. Her only record so far is a scattered chat thread.

List Agent Versions, a beta Managed Agents endpoint of the Claude API (`GET /v1/agents/{agent_id}/versions`), includes both on each version. The example response shows:

```json
"tools": [
  {
    "configs": [],
    "default_config": {
      "enabled": true,
      "permission_policy": {"type": "always_ask"}
    },
    "type": "agent_toolset_20260401"
  }
],
"mcp_servers": [
  {
    "name": "example-mcp",
    "type": "url",
    "url": "https://example-server.modelcontextprotocol.io/sse"
  }
]
```

The `tools` array holds a toolset of type `agent_toolset_20260401`, with a `configs` array and a `default_config`. Lucía finds the policy at `default_config.permission_policy.type`, which is `"always_ask"` here. Each entry in `mcp_servers` describes an MCP server by `name`, `"type": "url"` and its `url`, so she can list the addresses per version.